When staff leave, the HR process at a publishing house marks them inactive in the company directory and deletes nobody. Weeks after an editor's departure, the IT admin finds her still listed as a member in Claude.

This matters because the publisher uses Claude-issued auth, a beta identity source in Enterprise-managed auth on Team and Enterprise plans, and Claude signs connector sign-ins for current members of the organization. With directory sync (SCIM), Claude removes a member when the directory deletes them. It does not remove a member whom the directory only suspends or marks inactive.

For each departure, the admin should check that the person no longer appears in the Claude member list. The person should also be removed from each connected service, because access already granted there lasts until it expires.